**Question from a scripter:** I build the header value for a Claude Tag `bearer` credential by string concatenation from a config file. Just the raw token, or more? Any whitespace traps?

**Answer:** Provide the complete header value exactly as the service should receive it. For `Authorization`, that includes the scheme word:

```json
{"name": "Authorization", "value": "Bearer YOUR_TOKEN"}
```

A raw token alone would lack the scheme, since `value` is the whole thing. As for whitespace, a space between scheme and token is fine, but `value` can't start or end with one. Concatenation can trip this: joining `"Bearer "` to an empty token leaves a trailing space. The field is required and secret, so responses won't echo it back. These rules are from the beta Claude Tag API, which is limited to Claude Enterprise organizations.